**Building internal apps without a development team**

An order follow-up tool, a supplier portal or a stock overview for the warehouse are examples of internal apps that a business can get without having a development team. The starting point is a description of the need, given to Claude by the user. With the Millentic connector from the Claude marketplace, Claude turns that description into an app, which is called a Millentic Interface.